**New to this repo. Since the fraud-detection skill quotes the NCCI manual, I figure the policy PDFs are loaded into DuckDB like everything else. Is that so?**

They aren't. In Anthropic's anthropics/healthcare fraud-detection skill, `reference.duckdb` holds only keyed tables that detectors join against, with keys such as HCPCS, NPI, ICD-10 and county. Un-keyed prose, including the NCCI manual and MLN articles, gets no DuckDB table.

A policy document of the `pdf` kind is fetched with curl and converted with `pdftotext -layout` into `policy/<name>.txt`. The files stay on disk as `policy/*.{pdf,txt}`. The prompts for the skill's adjudicate stage, where Claude weighs the judgment calls on detector findings, cite these documents by name, and nothing queries them by key.